**Q: How do I stop developers' own hooks from running in Claude Desktop SSH sessions? I want ours and nothing else.**

Set the `allowManagedHooksOnly` key to `true` in Claude Code's managed settings, the administrator-deployed configuration, on the remote machine:

```json
{
  "allowManagedHooksOnly": true
}
```

Then start a new session. With the key set, Claude Code runs only the hooks that your organization deploys.

Location matters here. An SSH session in Claude Desktop runs Claude Code on the remote machine, and Claude Code reads that machine's managed settings. Hook policy therefore belongs on the remote host, not on the computers where users run Desktop.